A bicycle repair shop's quoting agent keeps leaving labor prices out of its estimates. The developer has rewritten the instructions three times with no improvement. Before a fourth rewrite, the tool results deserve a look, because in Claude Managed Agents (beta) failed tool calls often explain why an agent behaves unexpectedly.

The session viewer in the Claude Console, open to Developers and Admins only, makes the check quick. From `platform.claude.com/sessions`, select the session and open the **Tools** tab in the Inspector, the resizable side panel. It lists the tools that the session's agents are configured with, along with call counts, failures and median duration. Suppose the shop's price-lookup tool shows failures there. Selecting that tool lists its calls, and the developer can jump to one in the transcript to read its input and result.